**My agent loop runs for hundreds of turns on a message thread. Which context management options can I turn on?**

Message threads on the Claude API (beta header `message-threads-2026-08-12`) accept exactly two forms:

1. The context edit `clear_thinking_20251015` with `keep: "all"`.
2. Compaction at a token threshold through the `compact_20260112` edit, with `pause_after_compaction` set to `true` and no `instructions`. The default for that flag is `false`, so set it explicitly. This form is available on the Claude API, Claude Platform on AWS, and Claude in Microsoft Foundry.

A request with `thread` gets a 400 error if it uses `clear_tool_uses_20250919`, uses `clear_thinking_20251015` with a different `keep` value or with none, or uses threshold compaction in any other form.